How much of a PDF Claude Code takes in at once depends on the document's length. A short `.pdf` file is read in its entirety. Once a PDF runs past 10 pages, Claude works through it in ranges of up to 20 pages at a time, so a 45-page manual needs at least three reads. Claude states each range, such as `"1-5"`, in the Read tool's `pages` parameter.